**I'm new to the Claude Console. Our test users have finished trying our Linked billing app, and Anthropic invoices our company for API usage. What do I click to release it?**

It takes two clicks on buttons with the same label. Click **Publish app**, and when the dialog box opens, click **Publish app** there as well. That short flow applies because your organization has invoiced billing, meaning Anthropic invoices it for API usage and it doesn't buy prepaid credits.

You need the Admin role, and client authentication has to be set up for the app first. No review follows, so the second click makes the app live for any eligible customer. Linked billing is part of Claude Platform OAuth, which is in beta, so its behavior can change.